**Onboarding note: which of our calls carry the Linked billing header?**

New engineers often ask whether every Claude API call from our back end needs `user-profiles-billing-2026-10-01`. It doesn't, and this note explains the rule.

Some background first. Our customers can link their own Claude organization to our OAuth app, and we then decide per request who pays. Claude Platform calls this Linked billing. The request field involved is `billing_policy`.

The string above is a beta header. Such headers are how the Claude API grants access to experimental features and new model capabilities ahead of their arrival in the standard API. Linked billing requires exactly this one.

The rule follows the field, not the model or the customer: a request needs the header only if it sends `billing_policy`. In Python, our check looks like this:

```python
LINKED_BILLING_BETA = "user-profiles-billing-2026-10-01"

def needs_linked_billing_header(request: dict) -> bool:
    return "billing_policy" in request
```

Two cases show the difference:

- A chat turn that a customer's user triggers, and that we bill to that customer, sends `billing_policy`. It needs the header.
- An internal evaluation run is our own usage, which we must not bill to a customer. We send it without the field, so the header isn't needed.

Changing models changes nothing here. Linked billing is in beta whichever model we pick, from `claude-haiku-4-5-20251001` to `claude-opus-5-6`, and the Claude API provides it in beta through the Messages API for all models.

Keep the header value in one constant. Claude Platform OAuth is a Beta Service, which means that its endpoints, parameters and behavior can change during the beta and that it might not be suitable for production use.